**Q: I've shipped a few SDK integrations, so just confirming my read: for the Zoom Meeting SDK on Android, auth sits between initializing the SDK and asking to join the meeting?**

Yes. The Android Lifecycle Workflow guide in the partner-built Zoom plugin for Claude, kept in Anthropic's knowledge-work-plugins repository, makes authentication for SDK access the third of six steps. It follows SDK initialization, which is step two, and it precedes the request to join or start a meeting, which is step four. For the method of authenticating, the guide names "non-login/API user paths or signed flow". Whichever of those an app uses, the position in the sequence stays the same: the SDK is initialized, the app authenticates, and only then does the join or start request go out.